While reviewing what an install would put on a non-GKE cluster, Olu notices that the `cma-dispatcher` Role has no permission on Secrets and cannot create Sandbox objects. A colleague's GKE install has both, and Olu suspects that his copy is incomplete.

It is complete. The dispatcher has two ways to give a CMA session its sandbox, selected by `-claim-mode`: the claim path (`sandbox_claim`), where it creates a SandboxClaim, and the direct path (`direct`), where it creates the Sandbox and a nonce Secret itself. The chart's Role carries the claim path's grants. Only this setting adds the direct path's grants:

```yaml
platform: gke
```

As a result, upstream installs never hold verbs they do not use. The colleague needs the setting because the GKE add-on's admission policy bans every kubelet-issued credential in a sandbox pod, which requires the direct path. On his upstream claim-path install, Olu leaves it unset.